**Q: I'm helping teammates get set up with Claude Code. What do people usually get wrong with API keys and logins?**

Three mistakes are common. One is putting `ANTHROPIC_API_KEY` in a shell configuration file, such as `~/.zshrc` or `~/.bash_profile`, and later forgetting that it is there. Another is changing an environment variable without restarting the terminal. The third is assuming that the subscription is in use when an API key is configured in the environment. Claude Code prioritizes that key over the subscription and charges its API account at pay-as-you-go rates, even when the person is logged in with a claude.ai subscription. Have teammates run `/status` in Claude Code periodically to see which authentication method is active.